MCP tunnels have a different release status in each product that supports them. In Claude Enterprise they are available. On Claude Platform they are in research preview. In both products the purpose is the same: a tunnel lets Claude use a Model Context Protocol (MCP) server that runs inside your private network.